`max_tokens` values and cost estimates deserve a second look when an application switches from Claude Haiku 4.5 to Claude Haiku 5.5, and prompts should be recounted in tokens. The newer tokenizer in Claude Haiku 5.5 counts the same text as approximately 30 percent more tokens, and the precise increase depends on the content, so recounting gives a figure that the approximate percentage cannot. Existing `max_tokens` settings remain valid on Claude Haiku 5.5, though thinking tokens count toward that limit.